**Hooking Claude up to another service**

*Question:* How do I get Claude to work with an outside service that my team uses?

*Answer:* Build your own MCP server. MCP is an open standard, and an MCP server that you write is a way to connect Claude to services outside of it. As a developer you can create that connection yourself. Claude Academy (academy.claude.com) teaches how to connect Claude to outside services with your own MCP server as part of "Build with Claude," its collection on Claude Code, the Claude API, and agents.